**Q: Did anyone actually test the new MCP enum schemas, or were they just written down and accepted?**

They were tested. The authors of SEP-1330, the Model Context Protocol (MCP) proposal on elicitation enum schemas created on 2025-08-11, used stored validations in the JSON Schema Validator at jsonschemavalidator.net. The checks ran at two levels. First, all of the proposal's example instance schemas (concrete enum schemas, such as its "Color Selection" examples) were validated against the proposed `EnumSchema` meta-schema, which is the schema describing what an enum schema may look like. Second, valid and invalid values were run against those example instance schemas. SEP-1330 is Final and kept as a historical record, so consult the current MCP specification for today's requirements.